**Readiness checklist for fast, overlapping incidents**

The sixth project in Anthropic's "Seven security projects for defenders to start now" (December 18, 2026) asks teams to plan for incidents that move quickly and arrive together. Two findings support it. Palo Alto Networks Unit 42 saw attackers go from initial access to data exfiltration in 72 minutes in the fastest quarter of the cases it investigated. CrowdStrike found that criminal intruders in 2025 needed 29 minutes on average to move from the first system they compromised to another, and the fastest needed 27 seconds.

**If the response tools themselves are lost**
- [ ] Out-of-band communications are set up.
- [ ] Break-glass accounts exist.
- [ ] Runbooks and contact lists have offline copies.

**Outside help and obligations**
- [ ] An incident response firm is on retainer.
- [ ] Outside counsel is on retainer.
- [ ] The team knows its notification deadlines.

**If AI is part of the response**
- [ ] The AI is confirmed as approved for incident data.
- [ ] The team has applied for Defense Access in Anthropic's Cyber Verification Program.

**Practice exercise**
- [ ] A tabletop exercise is held with five incidents in the same week, a format Anthropic suggested in an earlier guide and still considers the right one.
- [ ] Legal, communications, and the executives who would have to make the hard calls take part.
- [ ] One scenario has a key supplier or the identity provider as the compromised party.
- [ ] CISA's tabletop packages and NIST SP 800-61 Rev. 3 have been reviewed as starting points.